Writers paste whole chapters into a novel-editing app, and a small meter in the corner shows how large the submission is in tokens. Behind the meter sits a formula that the developer invented: the word count multiplied by a constant chosen by feel.

Claude Platform offers a token counting API, which gives the meter a count from the platform in place of a guessed multiplier. Its usage and examples are published at `https://platform.claude.com/docs/en/build-with-claude/token-counting.md`, and the page can be pulled as Markdown:

```bash
curl https://platform.claude.com/docs/en/build-with-claude/token-counting.md
```

The developer adapts an example from that page, has the backend call the token counting API for the pasted chapter, displays the number that comes back, and removes the formula.